**`outsideLoop` in `ScheduleWakeup` output (Claude Agent SDK, TypeScript)**

`outsideLoop` is an optional boolean on `ScheduleWakeupOutput`, the result of the `ScheduleWakeup` tool. A true value means the call set or cancelled a wakeup that isn't part of a `/loop`. The field requires Claude Code v2.1.354 or later. Because the TypeScript Agent SDK's version tracks its bundled Claude Code version, an SDK release with the same patch number or later is needed.

```typescript
// Excerpt of ScheduleWakeupOutput
type ScheduleWakeupOutput = {
  outsideLoop?: boolean;
};
```